**Q: My setup button in the Verification Portal doesn't say Finish setup. Am I in the wrong place for EFS on Claude Platform?**

Not necessarily, because **Finish setup** is only one example of the label. For Enterprise Frontier Safeguards (EFS, in beta) on Claude Platform, the flow runs like this:

1. Go to the Verification Portal at portal.anthropic.com.
2. Under **Programs**, open **Enterprise Frontier Safeguards**.
3. Click the setup button that the page shows.
4. Answer the prompts, which cover how each organization is used and whether it processes PHI.
5. Stop when you reach the terms.

At the terms, either accept them or finish without them, according to what your company decided beforehand. Some choices along the way, such as linking an organization or selecting **Customer use**, can't be undone by your company.